**No managed-settings prompt in the middle of an install or update**

When a managed-settings consent prompt is pending, Claude Code holds it until the next interactive session rather than interrupting a running install or update to ask. The deferral applies to the two commands shown here, and it dates from version 2.1.246:

```bash
claude install
claude update
```